**Am I right that Clinical Trial Forecast reports aren't copy-edited for lay readers, so a term like "estimand" goes undefined?**

Yes. The copy-editing prompt in Anthropic's Clinical Trial Forecast skill tells Claude to write for a reader with a pharma development or biostatistics modelling background. It says that standard terms of the trade need no explanation and should be used.

Its examples of such vocabulary are responder difference in percentage points, non-responder imputation, estimand, co-primary, alpha allocation, attenuation, winner's curse, tetrachoric correlation, mixture prior, conditional power and Monte Carlo interval. An editor following the prompt would write "conditional power" or "mixture prior" directly and would not stop to gloss the phrase for a newcomer.